A Claude Platform workload that can tolerate results coming back any time within 24 hours can run at half price. The way to get that price is to submit the requests through the Batch API. Cached tokens are not excluded from the deal: all of a request's tokens, cached or uncached, are billed at 50% off.